To "stay current", the deploy script of a locksmith-training app stamps the release date onto a beta string. After the August build, each call to `claude-fable-5-2` comes back with a 400 error, and the logs show `server-side-fallback-2026-08-01` in the request.

The date is part of a fixed name. That beta enables the Claude API's server-side `fallbacks` parameter, which re-runs a declined request on a fallback model in the same call. Exactly two values are accepted, `server-side-fallback-2026-06-01` and `server-side-fallback-2026-07-01`, and any other `server-side-fallback-*` value returns a 400.

The fix in the Python SDK is to hardcode a valid string:

```python
response = client.beta.messages.create(
    model="claude-fable-5-2",
    max_tokens=16000,
    betas=["server-side-fallback-2026-07-01"],
    fallbacks=[{"model": "claude-opus-4-8"}],
    messages=[{"role": "user", "content": "How does a pin tumbler lock work?"}],
)
```

This array form of `fallbacks` works with either accepted value, while the scalar form `fallbacks: "default"` needs the `-2026-07-01` one.